**Q: I've seen "DSMB" all over trial paperwork but never had it explained. What does one actually do, according to the anthropics/healthcare protocol template?**

A Data and Safety Monitoring Board (DSMB), as defined in the clinical trial protocol template in Anthropic's anthropics/healthcare repository, is an independent group of experts that advises the funding NIH Institutes or Centers and the study investigators. It has two primary responsibilities. The first is to periodically review and evaluate the accumulated study data for participant safety, study conduct and progress and, when appropriate, efficacy. The second is to make recommendations concerning the continuation, modification or termination of the trial. The board considers study-specific data along with relevant background knowledge about the disease, intervention or target population.